The Claude enterprise search project, labeled "Ask {org name}", normally appears in the sidebar. When it is missing, there are three things to check. Verify that the account is on a Team or Enterprise plan. Have an Owner confirm that the feature is enabled for the organization. Then try refreshing the browser, or signing out and back in.